Marisol runs the help desk of a bicycle rental company. A developer set up an agent for the desk whose memories are kept in a memory store on Anthropic's beta API. One morning Marisol notices that a note about deposit rules reads differently than she remembers, and she asks whether the record of past changes can be pulled up.

It can, because in this API every change to a memory adds one memory version, and each version records the kind of change: `"created"`, `"modified"` or `"deleted"`. The developer fetches the versions with the List Memory Versions endpoint of the beta API:

```
GET /v1/memory_stores/{memory_store_id}/memory_versions
```

The method is `GET`, and the path has one placeholder. The developer replaces `{memory_store_id}` with the ID of the help desk's memory store, and no version ID is needed for listing.